Nothing happens for several seconds, and then a whole paragraph lands at once. That is how a command-line helper for writing commit messages behaves, even though it streams from Claude Opus 5.6. The author suspects the request, but the culprit is the line `print(text, end="")`.

Streamed Claude API text printed from Python needs `flush=True`, so that tokens show immediately. The `end=""` argument keeps the pieces joined without line breaks, and `flush=True` sends each piece to the terminal as soon as it is printed.

```python
with client.messages.stream(
    model="claude-opus-5-6",
    max_tokens=64000,
    messages=[{"role": "user", "content": f"Write a commit message for:\n{diff}"}]
) as stream:
    for text in stream.text_stream:
        print(text, end="", flush=True)
```

In this code, `diff` is the staged change and `text_stream` is the Python SDK's iterator over text pieces. The same `print` call is right inside an `async for` loop over `stream.text_stream`.